A technical writer at a manufacturer has built a large skill with several long reference files. She asks her administrator how much text the security scan in Claude Desktop can take.

The answer depends on the configured models. Claude Desktop v18.35363.2 (2026-12-04) changed `skillScanningEnabled`, the managed key for skill scanning. Scanning accepted just under 1 MB of text, in one file or several, when `inferenceModels` (the list of configured models) has Claude Opus 5.5 or Claude Sonnet 5.5.

The administrator checks two details in `inferenceModels`. The larger size does not apply if the model's entry sets `supports1m` to `false`. A model that is listed under another name needs `behavesAs`. Their entry for Claude Sonnet 5.5 uses an internal name, so he adds `behavesAs` to it.